The maintainer of an open-source note-taking app wants to ask followers on Mastodon which feature to build next. He worries about wording that nudges people toward his favorite, and about treating a few hundred eager voters as the whole user base.

The `mastodon-community-feedback-poll` skill addresses both worries. It belongs to Mastodon Posts Skills - Automations.app, a Claude marketplace plugin made by Automations.app. By the listing's description, the skill prepares neutral Mastodon poll drafts together with interpretation plans, so the question and the way of reading its results are both worked out. These respect four things: instance limits, which are the limits of the Mastodon server in use; single/multiple choice semantics; participant privacy; and self-selection bias, the skew that comes from only those who choose to vote being counted. That last item bears directly on how the maintainer reads his results.